`scripts/make_manifest.py` generates the work manifest in the Claude Code Migration Kit. The dependency-map prompt runs it as its closing action, once a review round is clean:

```
python3 scripts/make_manifest.py --order migration/depmap/order.txt --out migration/manifest.tsv --sub '<source prefix>=<target prefix>' --sub '<source ext>=<target ext>'
```

The substitutions encode the rulebook's naming rules (§4). Claude reports the unit count from `wc -l`, not a narrated total. Prompt 04's queue reads the output, `migration/manifest.tsv`.